An executive director is deciding whether to let a staff member try Claude on the volunteer program. His question is practical: what would actually be in hand at the end?

Claude Academy's volunteer management example answers with four core deliverables that Claude creates for a tutoring nonprofit. The first is a document of role descriptions for each volunteer position. The second is a complete onboarding guide. The third is a library of communication templates for emails and messages. The fourth is a volunteer tracking system built as an Excel workbook. Taken together, they form a professional volunteer management system that scales as the program grows. To get a comparable set, the staff member describes the organization to Claude, names those four deliverables in the request, and provides context such as the mission, roles, training requirements and background check policies.